**Comparison: the two components of Docsworth**

The Claude marketplace lists a plugin named Docsworth that is built for Claude Code and has two components. One cites existing pages, and the other works on runbooks, the documents that lay out steps for operational tasks. According to the plugin's listing, the overall offering is engineering knowledge that is team-owned and verified.

| | MCP server | Skills |
|---|---|---|
| What it deals with | Canonical pages | Runbooks |
| What it does | Cites pages | Drafts, updates and verifies runbooks |
| Stated limit or route | Only canonical pages inside their review SLA | Through pull requests (PRs) |

**The server.** MCP stands for Model Context Protocol, and an MCP server connects an application to information or tools outside it. Docsworth's listing claims that its server restricts citations to canonical pages, meaning the authoritative ones, that are inside their review SLA, the service-level agreement on when a page must be reviewed. Under that rule, being canonical is not enough. A canonical page that has fallen outside its review SLA would not be cited, and neither would a non-canonical page.

**The skills.** Where the server points to pages, the skills act on runbooks. Docsworth includes skills for writing a draft of a runbook, for updating one, and for verifying one. The listing gives pull requests, which are proposed changes submitted for review, as the route for these actions.

**Matching a task to a component.** A Claude Code user looking for citations to engineering pages is dealing with Docsworth's MCP server and its canonical, inside-SLA rule. Someone who needs a runbook drafted, updated or verified is dealing with the skills and their PR route.